**Letting the assistant open the logbook**

An astronomy club stores years of observing notes. Its app searches them with each member's message, then hands the hits to Claude along with the question. The volunteer developer wonders whether the lookup must always happen in her code first.

Her design is already retrieval augmented generation (RAG): documents from an external knowledge base are retrieved at runtime and passed into the model's context window, the text it can reference while generating. RAG does not require the model to do the fetching, so her version is valid as it stands.

The alternative is to let Claude retrieve the data itself. That takes two pieces: tool use, and a retrieval function, which here would be her existing search over the observing notes. In either arrangement, the relevant notes are retrieved before the answer is generated.